A cleanup job for a cosplay pattern-drafting tool is supposed to delete old uploaded sketches and archive unused agents. It reuses the role that generates sewing instructions, and both cleanup steps are denied. That role has only `AnthropicInferenceAccess`, the managed policy on Claude Platform on AWS for running synchronous and batch inference.

The policy does not grant file creation or deletion, which explains the first failure. It also grants no Claude Managed Agents write action (create, update, archive, delete, process or rotate), which explains the second. Other gaps follow the same pattern: skill management, user profile management, workspace mutation, encryption key management and telemetry destination management are all outside it. The cleanup job needs further grants, such as a custom policy allowing `aws-external-anthropic:DeleteFile` for the sketches.